Rafael manages the Macs at a video production company. Editors and accountants need different Claude Desktop settings, and he has sketched a layered plan: one shared base profile for all Macs, with small add-on profiles holding each team's differences.

On macOS, Claude Desktop calls for a simpler layout. Each Mac should get one machine profile, meaning a profile that the MDM (device management tool) installs for the whole computer, and that profile should contain every key.

He has two ways to vary settings between teams. He can build a complete machine profile for each team and scope each one to a device group, such as the editors' Macs and the accountants' Macs. Or he can serve per-user configuration from a bootstrap server, in which case the profile he deploys carries only the bootstrap keys.